**Decision guide: when the privilege-log-review skill keeps a designation and flags it**

The privilege-log-review skill in Anthropic's claude-for-legal litigation-legal plugin starts from a default. An entry that is neither confidently privileged (✅) nor confidently not privileged (❌) is uncertain (✅ + ⚠️): the privilege designation stays and the attorney gets a flag. Claude is instructed not to withhold a designation on its own assessment of a subjective test. These questions show where that default applies.

**Does the in-house lawyer do both legal and business work?** Whether the communication was legal or business advice is a dominant-purpose call, and the attorney makes it. Keep and flag.

**Was a third party present?** The person may be within the privilege through a common interest or as an agent, or their presence may waive it. Keep and flag.

**Is the document part legal and part business?** The options are partial redaction, full withholding or production. The attorney chooses the treatment.

**Was the work product prepared before litigation began?** "Reasonable contemplation of litigation" is fact-specific, so the designation stays with a flag.

**Is the later-sharing history ambiguous?** Keep the designation and flag the waiver question.

**Is there an attachment?** It is analyzed apart from its parent document. It keeps its designation unless it is confidently ❌, and it is flagged where privilege depends on a subjective call. A privileged email can carry a spreadsheet of sales numbers that is not privileged.

Whichever question triggers the flag, the flag names the specific open issue and sets out the evidence for and against privilege. That record lets the attorney decide without re-reading the document cold.